Months ago, someone on a catering-quote team wrote a joke into a tool description: "asks the grumpy pricing spreadsheet". Now it shows up in the company-wide monitoring view, although nobody turned on conversation capture.

This is how OpenTelemetry tracing for the Claude API is meant to work. Its default content mode, Metadata only (`metadata_only` in the Anthropic SDK), excludes model prompts and responses from spans, the steps that make up a trace. It still includes text that the developer chooses, such as the names and descriptions of agents and tools and the names of MCP servers. Identifiers, timing, status, and token counts are included as well.

Staying on Metadata only therefore won't hide the joke. The team should reword the description and write agent, tool, and MCP server labels knowing that they can appear in the observability platform.